**Manual mode: messages from other devices and search results**

Manual mode in Cowork covers two further link sources that need no prompt. First, when you send a message from your phone or the web to a task running on your computer, Claude fetches all the links in its text without asking. Second, in some tasks, Claude fetches the pages that its own web search found. Both describe the latest Claude Desktop; earlier versions and cloud tasks can differ. Neither applies if your organization deploys Claude Desktop with its own model provider.